**My session went to `session.status_rescheduled`. Should my code retry, or is the session dead?**

Neither. In Claude Managed Agents (beta), `session.status_rescheduled` means that a transient error occurred and the session is retrying automatically.

The status that marks an ending is `session.status_terminated`, which follows either an unrecoverable error or the session being archived. The two remaining statuses are routine: `session.status_running` means that the agent is actively processing, and `session.status_idle` means that it finished its current task and is waiting for input, with a `stop_reason` that indicates why it stopped.

For error details, watch `session.error`. It includes a typed `error` object (`Error` in C# and Go) with a `retry_status` (`retryStatus` in Java and PHP, `RetryStatus` in C# and Go).